Imagine a scheduled job that pulls transcripts of local sessions, those run on users' machines, from the Claude Compliance API. On one run every request fails with the same 404, and so does the list request. The job should discard none of its queued IDs and should retry on its next run. If later runs fail the same way, contact your Anthropic representative with the `request-id` header value. This handling applies to the message `Local sessions are not available.`